**Can PgBouncer go to session mode live, with nothing restarted?**

*Hoping to avoid restarts while we prepare self-hosted Claude Managed Agents for 0.20.0. We're in transaction mode today.*

Plan on restarting something. If PgBouncer changes mode without a restart, some API requests fail, and sessions can stop answering for several minutes unless you restart your servers.

The switch has two steps:

1. Set `pool_mode` to `session` in `pgbouncer.ini` or in your provider's settings. Include any override for your database or user.
2. Reconnect the servers. Stop a self-run PgBouncer with `SHUTDOWN` and start it again. If you reload it instead, or your provider manages it, restart the Managed Agents servers right after the change.

Choose a quiet time, since requests can fail while you switch.